**The Customize toggles for PR Steward**

The **Customize** toggles decide what PR Steward, Claude Code's agent for GitHub pull requests, works on. Under **PR Steward** in **Settings > Code** on claude.ai, select **Customize** for **How much should Steward do on its own?** Each toggle is on until you turn it off:

* **Failing CI and merge conflicts**
* **Findings from Code Review and other review bots**
* **Reviewer comments**, with **Reply and resolve threads** beneath it, which needs **Reviewer comments** on
* **Include your draft PRs**

A repository's `.claude/skills/steward/SKILL.md` can say something different from your toggles.